After a language-tutoring chat app switches to showing Claude's replies word by word, the tracking column in its logs goes empty. The code still reads `_request_id` from the final message, as it did before the change.

In the Anthropic TypeScript SDK (`@anthropic-ai/sdk`), `_request_id` holds the value of the `request-id` response header, and it exists only on the top-level object that a method returns. Nested objects lack it, and so do messages built from a stream. For a stream from `client.messages.stream()`, the ID is on the stream itself as `stream.request_id`:

```typescript
import Anthropic from "@anthropic-ai/sdk";

const client = new Anthropic();

const stream = client.messages.stream({
  max_tokens: 1024,
  messages: [{ role: "user", content: "Quiz me on Spanish verbs" }],
  model: "claude-opus-5-6"
});
const message = await stream.finalMessage();
console.log(stream.request_id);
```

Read it after `await stream.finalMessage()`, as shown, or inside a `text` event handler if the tutor needs the ID while the reply is still arriving.